For a question about San Francisco's weather to end in a `get_weather` call and not a direct reply, a Python request to the Claude Messages API defines the tool and then names it as mandatory. The model has to accept forced tool use; Claude Opus 5 (`claude-opus-5`) does, while Claude Opus 5.6, for example, answers with a 400 error. The argument that does the forcing is `tool_choice`, with type `tool`.

```python
client = anthropic.Anthropic()

response = client.messages.create(
    model="claude-opus-5",
    max_tokens=1024,
    tools=[
        {
            "name": "get_weather",
            "description": "Get the current weather in a given location",
            "input_schema": {
                "type": "object",
                "properties": {"location": {"type": "string"}},
                "required": ["location"],
            },
        }
    ],
    tool_choice={"type": "tool", "name": "get_weather"},
    messages=[{"role": "user", "content": "What's the weather like in San Francisco?"}],
)
```